**Stopping one bad question from ending a whole benchmark**

Across a 900-question set such as DeepSearchQA, a single response from the Messages API may end with `stop_reason="refusal"` or hit an error that retries cannot recover. Left uncaught, the resulting exception aborts the entire run. The better outcome is a zero for that question and normal processing of the rest. In Python this comes from wrapping each per-question call in try/except, which in the Claude Cookbook's agentic search harness means the `sample()` function that drives one question through the loop:

```python
try:
    r = sample(q["problem"])
except Exception:
    r = None  # score this question as zero and move on
```